Before a departed member's email address is reused, Anthropic advises admins to remove that person from each service they were automatically connected to through Claude. The reason is that any access a service already granted stays valid until it expires, even though Claude no longer signs the person in after they leave the organization. This warning applies to plugin auto-connect, the Claude beta announced on November 3, 2026 that matches members by email and connects them to plugins at login.